The support team at a podcast hosting service wants a small admin script that shows what an episode-notes agent has done in a given session. The developer doesn't want to hold a live connection open for this. One request that prints the activity is enough.

Polling fits here. A Claude Managed Agents session (beta, under `client.beta` in the TypeScript SDK) records its activity as events, and `client.beta.sessions.events.list` fetches them given the session ID. The returned object holds the events in `data`, and every event has a `type` and an `id`:

```typescript
const events = await client.beta.sessions.events.list(session.id);
for (const event of events.data) {
  console.log(`${event.type}: ${event.id}`);
}
```

The loop runs over `events.data`. Following a session live is a different call, `client.beta.sessions.events.stream(session.id)`, which delivers events over server-sent events (SSE).